A newly promoted engineering manager is kicking off a project and plans to ask Claude for two things on day one: notes for the first meeting and a page listing who owns what. She wonders whether both will matter a month later.

The Claude Code team made the same pair, according to Kevin Martin's December 16, 2026 claude.com article. In October the team created and shared a "Project Tracker" artifact (an artifact is anything Claude makes for you) that held its overarching goals, milestones, owners, and rules. The same day it asked Claude for a meeting brief artifact to prepare for the project's first phase. At the time of writing, the team had not opened the brief since the meeting, but it continued to update and reference the tracker, which Martin calls "a living source of truth." The two artifacts shared a creation date and had very different lifespans.